# `skillOverrides` entries under an alias

A `skillOverrides` entry keyed by a bundled skill's alias, such as `checkup` for `/doctor`, applies to the skill behind the alias when it is set in Claude Code managed settings or in a file passed with the `--settings` flag. Through an alias, the entry can only restrict the skill further and can never make it more visible. If managed settings also contain an entry under the skill's own name, that entry takes precedence. Before v2.1.260, Claude Code didn't apply an entry under an alias to the skill in any settings source.